"Submitted" is defined broadly in the claude-code-playground Individual Contributor License Agreement (CLA) v2.2. It covers any form of electronic, verbal or written communication sent to Anthropic, PBC or its representatives. Examples include, without being limited to, electronic mailing lists, source code control systems and issue tracking systems managed by or on behalf of the Company to discuss and improve the Work, meaning the products it owns or manages. Communication that the contributor conspicuously marks or otherwise designates in writing as "Not a Contribution" is excluded.